A nightly shell script at a regional theater exports new show descriptions. Its maintainer wants each one turned into numbers for a "similar shows" feature without installing a language library on the box.

Voyage AI embeddings, vectors that capture text meaning, are available over plain HTTP, which suits a script. (Anthropic offers no embedding model; Voyage AI by MongoDB is one provider.) Requests go to the Atlas Embedding and Reranking API at `https://ai.mongodb.com/v1/embeddings`:

```bash
curl https://ai.mongodb.com/v1/embeddings \
  -H "Content-Type: application/json" \
  -H "Authorization: Bearer $VOYAGE_API_KEY" \
  -d '{
    "input": ["A comedy set in a lighthouse"],
    "model": "voyage-4",
    "input_type": "document"
  }'
```

The host depends on the key. Model API keys from MongoDB Atlas work with `ai.mongodb.com`, with one exception: a key scoped to a geography uses that geography's endpoint. The maintainer should check which kind of key the script was given.